Jules answers two questions in one afternoon on the Model Context Protocol (MCP) Discord. A long-serving Maintainer asks who signs off on a move to the tier with final technical say, and a helpful regular asks whose approval is needed to take on moderating the community.

SEP-2148, the MCP Contributor Ladder (a Specification Enhancement Proposal created 2026-01-15, Final status), names an approver for each. Advancement to Core Maintainer, the role with final decision-making authority over MCP's technical direction, is approved by the Lead Maintainers. A candidate is nominated by a majority of Core Maintainers and then approved, or is appointed directly by Lead Maintainers. Advancement to Community Moderator, the first escalation point for Code of Conduct violations, needs approval from 1 Core Maintainer or 1 Lead Maintainer.